**Q: First trial of my new Agent Skill produced a query with no Q4 date range. What's the right testing loop, and how do I report this?**

Run trials on related use cases with Claude B, a fresh Claude instance that has the Skill loaded. Check three things: whether it finds the right information, whether it applies the rules correctly, and whether it handles the task successfully. Your missing date range is the kind of miss to take back to Claude A, the instance that helped you write the Skill. Give it specifics:

```text
When Claude used this Skill, it forgot to filter by date for Q4. Should we add a section about date filtering patterns?
```

That message names the exact failure and proposes a possible fix for Claude A to work with.